**Timeline of a run of the Autonomous Coding Agent Demo**

The Autonomous Coding Agent Demo in Anthropic's claude-quickstarts repository builds an application across many sessions. Its README opens the timing notes with "Warning: This demo takes a long time to run!"

**Session 1, several minutes.** The Initializer Agent reads the specification file `app_spec.txt`, writes 200 test cases into `feature_list.json`, sets up the project structure and initializes git. This session may appear to hang, which is normal while the agent writes out all the features.

**Between sessions, 3 seconds.** The agent continues automatically after this delay. Every session starts with a fresh context window, and progress carries over through `feature_list.json` and git commits.

**Sessions 2 and later.** The Coding Agent resumes from the point where the previous session ended. It implements features one at a time and marks them as passing in `feature_list.json`. Each coding iteration can take 5-15 minutes, depending on complexity.

**A pause.** Pressing `Ctrl+C` pauses the run, and running the same command resumes it.

**The full app.** Building all 200 features typically requires many hours of total runtime across multiple sessions.

**After completion or a pause.** The generated application can be run from its folder with the setup script that the agent created:

```bash
cd generations/my_project
./init.sh
```

For Node.js apps the typical manual route is `npm install` followed by `npm run dev`. The app typically appears at `http://localhost:3000` or similar, and the agent's output or `init.sh` gives the exact URL.